The owner of a mid-sized machine shop watches her staff copy numbers between systems before they can price a job or write up a defect. She wants an AI tool that drafts this paperwork from the records the shop already keeps. Claude for Manufacturing, which Anthropic launched on November 12, 2026, is built for that situation. It is a plugin for Claude that bundles 17 skills and four connectors. The skills are processes that Claude can run, and the connectors link Claude to business software. Together they help manufacturers draft quotes, quality reports and supplier requests from the systems they already run. The range of work stretches from pricing a new job to diagnosing a stopped machine. The plugin is built so the person responsible can review and approve the work before it reaches a customer or supplier.